Adding cloud resources in the Claude Console is the wrong move for requests that reach Claude through a vendor's product. On that path the vendor does the connecting: it explains how the company should set up its own bucket and key, hooks them up, and switches the feature on inside its product. This division of work is how an approved company gets Enterprise Frontier Safeguards (EFS), a beta program, through a vendor that supports it.